Two data handling statuses describe Claude's browser use tool, the toolset through which Claude operates webpages in a developer's own browser. Zero data retention is marked eligible, subject to restrictions on Covered Models, while HIPAA is marked not eligible. Both statuses are stated for one applicable endpoint and toolset combination: requests to `/v1/messages` that use the `browser` toolset.